# Code review: a pinned model that keeps triggering a notice in Claude Code

The author reports a restricted-model notice on every launch. The organization restricts `claude-opus-4-8`, the team uses the Anthropic API, and the change under review names that model in three places.

A launch script:

```bash
export ANTHROPIC_MODEL=claude-opus-4-8
```

A settings file:

```json
{ "model": "claude-opus-4-8" }
```

A subagent's frontmatter:

```yaml
model: claude-opus-4-8
```

**Comment on the script and settings file.** Claude Code shows the substitution notice at startup whenever `--model`, `ANTHROPIC_MODEL`, or the `model` setting names a restricted model. Remove or update both values so it doesn't recur. The notice can still appear mid-session if an admin disables the running model in the claude.ai admin console.

**Comment on the frontmatter.** This line has a narrower effect. A notice that begins with a subagent, skill, or command name means only that one runs on the replacement model, while the session keeps its own. The `model` frontmatter still needs removing or updating, and skills and commands deserve the same check.

**Suggestion.** Consider the family alias `opus`. Claude Code reads `opus`, `sonnet`, `haiku`, and `fable` as requests for a model family. On the Anthropic API and Claude Platform on AWS, a restricted alias resolves to the newest version the organization permits, and `/model opus` is rejected only if every Opus version is restricted. A substitution notice naming the resolved version still appears in the restricted case. Versions before v2.1.205 judged an alias by its newest version alone.

**To avoid the notice,** run `/model` and choose from the picker, which hides restricted models. If the work needs `claude-opus-4-8`, ask the organization admin to enable it.